Getting a Claude reply as a comment on a Linear issue is the job of one example in the anthropics/claude-quickstarts repository on GitHub. Two triggers start the agent: an `@mention` of it inside the issue, or assigning the issue to it. The agent behind the comment is a Claude Managed Agent, meaning Anthropic hosts and runs it. This example is called Linear × Claude Managed Agents, and its code lives under `managed-agents/linear`.